Socket is a plugin listed in the Claude marketplace at claude.com/marketplace/plugins/socket. Its listing gives it the short description "Socket MCP server for scanning dependencies." Dependencies are the outside packages that a software project relies on. The server is built on the Model Context Protocol (MCP), and according to the listing it brings real-time dependency scanning directly into Claude.